**Q: Someone pasted our Claude Enterprise MCP tunnel's connect token into a shared channel. The tunnel is still on research preview and we're upgrading next week. Can the cleanup wait for that?**

No. When a tunnel credential leaks, responding to the leak comes before anything else, and that holds for a research preview tunnel too. Normally, an existing research preview tunnel in claude.ai means you start with the guidance on upgrading from research preview. A leak outranks even that, along with routine work such as tracking expiry dates, replacing a certificate authority (CA) that is nearing its date, or checking server certificate renewal. Go through the leak response now, and return to the upgrade and other maintenance once it's done.